**Switching on the block's `type` lumps every file action from Claude's code execution tool together. Is there a finer discriminator?**

Yes, one level down. All file operations from the `text_editor_code_execution` sub-tool share the outer block type `text_editor_code_execution_tool_result`. The inner `content.type` reveals the command:

| Command | `content.type` |
| --- | --- |
| `view` | `text_editor_code_execution_view_result` |
| `create` | `text_editor_code_execution_create_result` |
| `str_replace` | `text_editor_code_execution_str_replace_result` |

Each inner type has its own fields, so branch on it before reading them. With a Python SDK response from the Claude API:

```python
for item in response.content:
    if item.type == "text_editor_code_execution_tool_result":
        print(item.content.type)
```